**Q: Hi! When a Claude web search fails, how can I tell whether something was wrong with the search that was sent or whether it broke internally?**

Read the `error_code` in the `web_search_tool_result` block of the Claude API response. Three values point at the search request itself:

- `invalid_tool_input` means that a search query parameter was invalid.
- `query_too_long` means that the query went over the maximum length.
- `request_too_large` means that the search request as a whole was too big. The typical cause is a long domain filter list, so check how many entries you put in `allowed_domains` or `blocked_domains`.

A fourth value, `unavailable`, means that an internal error occurred. All four are delivered in the body of a 200 response, within an object of type `web_search_tool_result_error`.